**Is there an API call that shows every spend cap set on my Anthropic organization?**

Yes. The Claude API has a List Spend Limits endpoint, `GET /v1/organizations/spend_limits`, which returns the spend limits configured for your organization. The endpoint is in beta, so every request has to opt in by sending the value `spend-limit-reads-2026-09-26` in the `anthropic-beta` header:

```
anthropic-beta: spend-limit-reads-2026-09-26
```

The full URL is `https://api.anthropic.com/v1/organizations/spend_limits`. If your organization is a Claude Console organization, listing its limits is in an early access preview, and you request access through your Anthropic account team.